**`SKILL.md` and required packages**

`SKILL.md`, the main instruction file of an Agent Skill, is where the author should list the packages that the Skill requires. Listing them is half of the job. The author should also verify that each package is available by checking the Code execution tool documentation. The check matters because Skills run in the code execution environment, and on the Claude API that environment has no network access and no runtime package installation.